Short-term API keys have a specific intended use on Claude Platform on AWS. These time-limited tokens, generated from AWS credentials, are for architectures in which one process holds the AWS credentials and a different process makes the API calls. They add little when both roles belong to the same process. Any process able to generate the token locally already has the credentials needed for AWS Signature Version 4 (SigV4) signing, so SigV4 authentication is usually the simpler option there.